A procurement tool has agents that wait up to ten days for a manager's reply. The team wants idle session files cleaned up automatically and must pick a number of days without losing work in progress.

In self-hosted Claude Managed Agents on Kubernetes, `dispatcher.retentionDays` in `cma-values.yaml` lets the dispatcher (the component that assigns sandbox pods) delete a session's `/workspace` volume after its sandbox has been stopped that long. The value should exceed a session's longest wait for a message plus the longest outage. With ten days of waiting and two of outage, the team chooses more than 12.

Days stopped before the value was set also count, so deletion can start within about 5 minutes of applying it. The setting isn't a deadline either: the dispatcher can keep a volume longer. A session whose files must go should be archived.